**Web search tool combined with the medication dosing block**

The web search tool is one way to give Claude search access in an application whose system prompt includes Anthropic's medication dosing block, the text that governs children's over-the-counter doses. With search available, Claude checks the product's label first and answers afterward. That step makes the response slower and adds search costs. The blocks for Claude Fable 5.2 and Claude Opus 5.6 spell out a second step too: once the label is found, Claude confirms it against an official copy of that same label, with DailyMed given as an example.